The firmware for a small company's mechanical keyboards lives on GitHub. Its lone developer wants an assistant that keeps the platform's built-in tools and can also work with the project there, without hand-writing wrappers around GitHub.

Claude Managed Agents (beta, header `managed-agents-2026-04-01`) can attach GitHub's Model Context Protocol (MCP) server alongside the built-in toolset. In the Python SDK with `claude-opus-5-6`:

```python
agent = client.beta.agents.create(
    name="GitHub Assistant",
    model="claude-opus-5-6",
    mcp_servers=[
        {
            "type": "url",
            "name": "github",
            "url": "https://api.githubcopilot.com/mcp/",
        },
    ],
    tools=[
        {"type": "agent_toolset_20260401"},
        {"type": "mcp_toolset", "mcp_server_name": "github"},
    ],
)
```

The first `tools` entry is the built-in toolset, and the second exposes the server declared as `github`. No token appears here, because credentials come from a vault when a session starts. The MCP toolset defaults to `always_ask`, so each GitHub tool call needs user approval.